**Q: Claude Code supports a custom ripgrep configuration, doesn't it? Unrelated, but I'm also getting API key errors on my Mac.**

It used to, but Claude Code 2.0.30 removed support for custom ripgrep configuration. According to Anthropic's changelog, the removal resolved an issue where Search returned no results and config discovery failed.

The Mac problem may match another change in that release. For API key errors on macOS with a locked keychain, 2.0.30 added a hint to run this command:

```bash
security unlock-keychain
```

The hint applies to that specific situation, in which the keychain is locked.